**I'm writing a short piece on vaccination rates among kids and a colleague pointed me to the PopHIVE plugin for Claude. Where do its numbers on children's shots actually come from?**

They come from two places: CDC NIS and Epic Cosmos. The PopHIVE Public Health Data plugin, listed in the Claude marketplace, includes childhood immunization data drawn from both. Immunization figures are one part of a larger collection of PopHIVE public health datasets that the listing credits to Yale School of Public Health, alongside respiratory disease surveillance, chronic disease prevalence data and other subjects. For attribution in an article, CDC NIS and Epic Cosmos are the two origins that the listing names for the childhood immunization data.